Manual extended thinking, written as `type: enabled` with a `budget_tokens` value in the Messages API `thinking` parameter, is unsupported on Claude 4.7 and later models. Sending it to one of them, such as Claude Opus 4.7 or Claude Opus 5.6, produces a 400 error. Its replacement is adaptive thinking, in which the model determines when and how much to think:

```json
{"thinking": {"type": "adaptive"}}
```